**Q: `reclaim_older_than_ms` is how long a self-hosted Managed Agents session may sit idle before the worker lets go of it, correct?**

That's a different setting. On the SDK work poller, which polls a self-hosted environment's queue in the Managed Agents beta, `reclaim_older_than_ms` deals with work items that were claimed but never acknowledged. You give it a number of milliseconds, and items that were claimed and not acknowledged within that time are reclaimed. A value of `30000`, for instance, means 30 seconds. TypeScript names the option `reclaimOlderThanMs`, and Go names it `ReclaimOlderThanMs`.

The idle limit you're describing is `max_idle` on `EnvironmentWorker` (TypeScript: `maxIdleMs`; Go: `MaxIdle`), or `--max-idle` on the `ant` CLI worker. It defaults to 60 seconds.